The `organization_id` value for the Anthropic Terraform provider can be copied from claude.ai. Make your Claude Enterprise organization the active one, open **Settings > Account** (https://claude.ai/settings/account), and read **Organization ID**. That organization is the one used for Claude Tag, whose API is in beta and limited to Claude Enterprise. A Claude Console organization is separate from it. Managing the two together takes the provider's multiple identities, with one provider block per organization.